**When clinical-note-extract output is converted to i2b2 2010 labels, "history of" findings come out as a `historical` class, correct?**

That is mistaken, because `historical` has no i2b2 class. The clinical-note-extract skill, in Anthropic's anthropics/healthcare repository, records past or resolved findings with the value `historical` on its `temporality` axis. In the skill's projection to the i2b2 2010 assertion classes, used for benchmark scoring, such a finding projects to `present`, `absent` or `possible` according to the other axes. "History of DVT in 2018." is coded presence `present`, temporality `historical`, experiencer `patient`, so its i2b2 label is `present`.